Getting from a raw TRES Finance spreadsheet export to a structured summary that leads with the most important findings takes three stages in the TRES Finance plugin for Claude Code. The kind of report is worked out first from tab names and column headers, a script with report-specific checks is run next, and the results are presented last. This sequence is the workflow defined by the plugin's tres-report-analyzer skill.